**We call Claude through cloud providers. Where do thinking titles work, and why does Claude Sonnet 4.6 on `bedrock-runtime` give me a 400?**

Thinking titles, status lines streamed while Claude thinks, are in beta through the Messages API on these platforms:

- Claude API
- Amazon Bedrock
- Claude Platform on AWS
- Claude Models on Google Cloud, both Anthropic managed and Google managed
- Microsoft Foundry

Your error matches a known caveat. On Amazon Bedrock's `bedrock-runtime` endpoint, Claude 4.6 and earlier models might reject the `thinking-display-titles-2026-12-01` header with a 400 error. Claude Sonnet 4.6 is in that group, along with Claude Opus 4.6, Claude Opus 4.5 and Claude Haiku 4.5. If the header is rejected, omit it and set `thinking.display` to a value other than `"titles"`.